A roster of agents and the `workflows` setting can coexist on one agent in Claude Managed Agents. Setting `workflows: {type: "enabled"}` inside `multiagent` turns on dynamic workflows, in which the agent runs many agents in phases as a background job, and that setting can be combined with a roster. The two are not mutually exclusive, so configuring one does not rule out the other.